**Q: I thought context editing only handled tool output. Can it clear extended-thinking blocks too, and does order matter if I combine the two?**

It can, and order does matter. The Claude API has a `clear_thinking_20251015` context edit for extended-thinking blocks. It uses the same config shape as `clear_tool_uses_20250919`, the edit that clears old tool results, with a different `type`. When both are used, `clear_thinking_20251015` must be the first entry in the `edits` array:

```python
context_management={
    "edits": [
        {"type": "clear_thinking_20251015"},  # must be first
        {
            "type": "clear_tool_uses_20250919",
            "trigger": {"type": "input_tokens", "value": 30_000},
            "keep": {"type": "tool_uses", "value": 4},
        },
    ]
}
```

This Python snippet shows the thinking edit with only its `type` to illustrate the ordering. Tool-result clearing is used with the `context-management-2025-06-27` beta.